**I've handled streaming APIs before and want to log the raw events from Claude's Messages API. What sequence should I expect?**

A streamed Messages API reply is a series of events, and only some carry text. They come in this order:

1. `message_start` opens the reply, with content still empty.
2. `content_block_start` opens a content block, which holds one kind of content, such as text.
3. One or more `content_block_delta` events deliver a text block's text a few words at a time.
4. `content_block_stop` closes that block. Any further block opens and closes the same way.
5. One or more `message_delta` events report details about the whole reply, such as the stop reason and the token count.
6. `message_stop` ends the reply.